`zsh: no such file or directory: /plugin` in Zsh, and `bash: /plugin: No such file or directory` in Bash, mean that the Claude Code command `/plugin ...` was typed at a shell prompt, where no file named `/plugin` exists. Start a session and repeat the command inside it:

```shell
claude
```

```text
/plugin install <plugin>@<marketplace>
```

Alternatively, run `claude plugin install <plugin>@<marketplace>` directly from the shell.